**One subject, customers' own words, Claude's own answers**

Covering a single subject says little about how much freedom customers have. Two other things count for an assistant built on Claude: whether customers put questions in their own words, and whether they receive Claude's answers as written. When both are true, even an assistant confined to a field such as legal research isn't treated as limited. Under Claude Platform's classification of offerings, it remains promptable rather than non-promptable.